# Briefing: how scripted Claude Code runs start and stop in 2.1.333

This briefing is for teams that run Claude Code through `claude -p`, the SDK or a self-hosted runner. Release 2.1.333 made one change to launching and three to ending.

**At launch.** Some tool lists given to `--allowedTools` or `--tools` as several values now stop the launch. The list belongs in a single value:

```bash
claude --allowedTools "Read,Edit,Write"
```

**When the host disappears.** An SDK session now ends its background commands, monitors and wakeups once two conditions both hold: the host is gone, and no subagent is running. The opt-out is this setting:

```bash
CLAUDE_CODE_PRINT_BG_WAIT_CEILING_MS=0
```

As part of the same change, stream-json output adds `keep_alive` lines.

**When a mod still has work to finish.** Mods, the extensions that call Claude Code through the `$` object, gained `$.session.waitUntil`. Work that a mod registers this way makes `claude -p` and SDK runs wait at exit, for up to 30 seconds.

**When a `SessionEnd` hook runs long.** On the self-hosted runner, on some Linux hosts, a `SessionEnd` hook that passes its time limit now also has the background programs it started ended. The Claude Code changelog offers two remedies: finish in time, or use the post-session hook.

These three exit rules cover different work. The SDK rule concerns background commands, monitors and wakeups, the 30-second wait applies to work registered by a mod, and the runner rule concerns programs launched from a `SessionEnd` hook.